A browser-testing agent on the Claude API nudges the model every turn with a note such as "report failures before moving on." To keep the transcript tidy, the code inserts the note for one request and removes it from the next. Prompt cache reads have suffered ever since.

Deleting the note rewrites history. Prompt caching matches an exact prefix, so removing text from an earlier message invalidates the cache from that point onward.

A cache-preserving alternative needs no beta: append the reminder as a text block after the `tool_result` blocks in the user message, and never delete it.

```json
{"type": "text", "text": "Report failures before moving on."}
```

Earlier copies stay where they were, and each new turn adds its own. The previous request then remains an unchanged prefix of the next.